**Q: How many different ways are there to move a Claude Enterprise MCP tunnel install onto a new connect token? We use plain `kubectl apply`.**

A: Three, chosen by how the install runs and who writes the token:

1. **Helm, with a Secret you create yourself:** store the token in a new Secret and switch to it.
2. **Helm, with a secrets tool writing the Secret:** keep the Secret and restart the pods.
3. **Docker Compose:** briefly run a second tunnel client with the new token.

`kubectl apply` has no variant of its own in this list. For `kubectl apply` (Kustomize included) and for Argo CD, use the Helm instructions wherever your tool has none of its own, picking the first or second variant according to who writes the Secret.